**How skills keep token usage down**

Minimizing token usage while keeping specialized expertise available is the reason Anthropic's skills guide gives for splitting a Claude skill into three levels. The YAML frontmatter is always in Claude's system prompt, the body of `SKILL.md` loads when Claude thinks the skill is relevant, and linked files in the skill directory are opened only as needed. This layered design is called progressive disclosure, one of the guide's core design principles for skills.